**The HubSpot Integration for Claude**

HubSpot appears in the Claude marketplace at claude.com/marketplace/plugins/hubspot, where an "Add to Claude" button sits beneath the tagline "CRM context for every answer, insight, and action." CRM stands for customer relationship management, the practice of keeping organized records about customers and the sales and service work done with them. The purpose of the integration is to bring that HubSpot customer context into Claude.

The marketplace listing describes three kinds of work.

The first is working with records. A user can search HubSpot contacts, companies, deals, tickets, campaigns and more, and can also update them. Both happen without leaving Claude, so the integration writes to HubSpot as well as reading from it.

The second is marketing analysis. The integration can analyze how a campaign performed, and the listing names three content types that the analysis spans: emails, landing pages and blog posts.

The third is sales work. A pipeline is the set of open deals arranged by the stage each has reached, and qualifying a lead means judging whether a prospect is worth pursuing. According to the listing, users can forecast pipeline, qualify leads and update deal stages "in seconds." That speed is the listing's own claim.

These areas overlap through the record types. Deals are among the records that can be searched and updated, and they are also what pipeline forecasting and stage updates concern. Campaigns are likewise both a searchable, updatable record type and the subject of performance analysis.